How far does one admin credential go? A developer at a podcast-hosting service, working in a Claude Console organization, wants an internal panel that shows safety cases next to activity events, and later perhaps chats and files too.

In Claude's Compliance API, a Console Admin API key (`sk-ant-admin01-...`) receives its scopes at creation and never gains more. It reaches Safety Cases and Safety Notices only if it was created while the Safety Cases API was available to the organization, so an earlier key has to be replaced by a new one. It reaches the Activity Feed only if it was created while the Compliance API was on.

That is the limit. Any endpoint needing another scope returns 403 Forbidden to this key. Chats and files call for a Compliance Access Key, available only to organizations in a Claude Enterprise tenant. Reading a flagged message takes an access token instead of a key.